**Q: I asked for June 15 through July 31, 2026 and every auth count came back null. Shouldn't I at least get the July part?**

You won't get a partial value. In date-range rollup mode (`starting_date`/`ending_date`), the Claude API's beta Get Connector Usage endpoint (Claude Enterprise, `read:analytics` scope) computes `managed_auth_distinct_user_count` and `individual_auth_distinct_user_count` only when the whole window starts on or after 2026-07-01, the first day the data exists. Each is then exact: distinct users with at least one qualifying day. A range that starts earlier reports every managed-auth field as null. Move the start date forward; the other null conditions, such as reporting not being enabled, still apply.

```bash
curl 'https://api.anthropic.com/v1/organizations/analytics/connectors?starting_date=2026-07-01&ending_date=2026-08-01' \
    -H "Authorization: Bearer $ANTHROPIC_API_KEY"
```